If Claude uploads the same file on the same page twice, one yes from the reviewer can cover both attempts, while a different file or another page deserves a fresh question. The example approval callable for Anthropic's beta browser toolset gets this result in TypeScript by joining action name, URL and escaped input:

```typescript
const key = `${name} ${page} ${detail}`;
if (!granted.has(key) && (await askUser(question))) {
  granted.add(key);
}
return granted.has(key);
```

Only approved keys enter the `granted` set, so a refused call prompts again if repeated. `askUser()` is developer code inside `confirm`.